Support for mid-conversation system messages, the `role: "system"` entries that an application appends to `messages[]` in the Claude API, requires no beta header. It covers Claude Opus 4.8, Claude Opus 5, Claude Opus 5.5 and Claude Opus 5.6; Claude Fable 5, Claude Fable 5.1 and Claude Fable 5.2; Claude Mythos 5, Claude Mythos 5.1 and Claude Mythos 5.2; Claude Sonnet 5.5 and Claude Sonnet 5.6; and Claude Haiku 5.5. Claude Sonnet 5 is excluded, and requests to it use the top-level `system` field. The platform serving the model must also support the feature.